**`/mnt/session/outputs/` in Managed Agents**

`/mnt/session/outputs/` is the directory in a Managed Agents session for files that you want to retrieve. Files the agent writes to that path can be downloaded with the Files API. It is separate from `/mnt/session/uploads`, where files you uploaded are mounted in the session's sandbox as read-only resources.